**Testing an agent with partial or sensitive evidence**

Sensitive real data goes into a test only with the founder's comfort, because session data is stored (no ZDR), and the fallback is hand-redaction or synthesized look-alikes. A founder with no data co-writes 2–3 plausible test inputs, and the opening week of real use is flagged as the evaluation. Inputs lacking right answers make the founder the grader on run #1, feeding sharper criteria into run #2. A lone good artifact serves as the basis for the rubric. The launch-your-agent skill for Claude Managed Agents prescribes these fallbacks when no golden set of known-good cases exists.